`claude.googleapis.com` and `anthropic-managed-claude.cloudpartnerservices.goog` are the two services that must be enabled on every project that calls Claude Models on Google Cloud (Anthropic managed). The first, `claude.googleapis.com`, serves the API and also defines the IAM permissions, and calls fail without it. The second, `anthropic-managed-claude.cloudpartnerservices.goog`, is the Marketplace service that attributes the project's usage to your subscription.